**Allow all for this website**

Allow all for this website is a button on some Cowork web fetch prompts, in tasks on your computer. It lets Claude fetch the current link and later links to the same host name in this task, until Claude Desktop restarts. A subdomain counts as a different website. If an admin requires a prompt before each fetch, the button might cover only the current link. This describes the latest Claude Desktop; earlier versions and cloud tasks can differ, and not every account has the prompt.